**Q: We use the Amazon Bedrock Mantle endpoint with Claude Code. What happens when I put Mantle model IDs in `availableModels`?**

Any `availableModels` entry that starts with `anthropic.` is added to the `/model` picker as a custom option. When the Amazon Bedrock Mantle endpoint is enabled, Claude Code routes the entries that match the Mantle format to that endpoint.

Watch the side effects. The setting still restricts the picker to the entries you listed. And because a Mantle ID embeds a family name, it counts as a specific entry, which disables that family's wildcard entry, such as `sonnet` for a Sonnet ID. Alongside your Mantle IDs, list the version prefixes or full model IDs that you want users to keep selecting.